# Code review: plugin configuration in the TypeScript Agent SDK

**Change under review:** load two plugins (directories of custom functionality that extend Claude Code) into a Claude Agent SDK session. One is the team's own plugin, and the other is distributed through a marketplace.

**Comment 1: the first path is one level too deep.** The draft pointed at the `skills/` folder inside `my-plugin`. A plugin path should name the plugin's root directory, meaning the parent of `skills/`, `agents/`, `hooks/`, `commands/`, or `.claude-plugin/`. The correct value is `"./my-plugin"`.

**Comment 2: the marketplace plugin needs a local copy.** The draft tried to refer to the plugin by its remote location. The `plugins` option takes local file system paths, and `"local"` is the only `type` value the SDK accepts. Download a plugin from a marketplace or remote repository first, then supply the directory it was saved in.

**Comment 3: two locations in one list are fine.** The SDK supports loading multiple plugins from different places, so both entries can stay in one `plugins` array.

**Comment 4: check what the relative path depends on.** `"./my-plugin"` is resolved relative to the `cwd` option. If the plugin doesn't sit under that directory, use a full path in the style of `"/home/user/plugins/my-plugin"`.

**Approved version:**

```typescript
import { query } from "@anthropic-ai/claude-agent-sdk";

for await (const message of query({
  prompt: "Hello",
  options: {
    plugins: [
      { type: "local", path: "./my-plugin" },
      { type: "local", path: "/absolute/path/to/another-plugin" }
    ]
  }
})) {
  // Plugin commands, agents, and other features are now available
}
```